**Is the MCP Enterprise IG just collecting complaints?**

No, pain points are only part of what it records. When the Model Context Protocol (MCP) Enterprise Interest Group captures a requirement, meaning an enterprise deployment need that the protocol does not address today, it also captures the enterprise opportunity that the requirement represents. The reasoning is that closing these gaps is what unlocks broader enterprise adoption and value. A requirement therefore describes both what hurts now and what becomes possible once the gap is closed, and it is turned into problem statements and recommendations for the relevant Working Groups.